# Decision guide: does the Skills Extension require changes to your MCP code?

SEP-2640 (the MCP Skills Extension, created 2026-04-23, status Final) defines how Agent Skills travel over MCP as `skill://` resources. Find the case that matches your project.

**You run a server that does not implement the extension.** Nothing changes. The server exposes no `skill://` resources, and the clients already using it are unaffected.

**You maintain a client that does not implement the extension.** It keeps working. If a server offers `skill://` resources, the client sees them as ordinary resources.

**You already serve skills with your own `skill://` URI structure.** You need to adjust it to conform, and the work is mechanical, not semantic. The proposal cited FastMCP's SkillsProvider as an example that diverged in three areas:

- URI structure
- discovery, with a per-skill `_manifest` versus a central index
- metadata mapping

**You want to adopt the extension in a new server.** The protocol surface to learn is three methods: `skills/list`, `skills/get` and `resources/directory/read`. The extension adds no other methods, message types or schema changes. The proposal's illustrative Python SDK example shows the URI shape to aim for, with a decorator that takes the skill path:

```python
@server.skill("acme/billing/refunds")
def refunds():
    return Path("./skills/refunds")

@server.skill("git-workflow")
def git_workflow():
    return Path("./skills/git-workflow")
```

Clients reach the refunds skill at `skill://acme/billing/refunds/SKILL.md` and the Git skill at `skill://git-workflow/SKILL.md`. The path passed to the decorator appears in the URI, and the returned `Path` names the local directory holding the files.

For binding requirements, use the current MCP specification, since the SEP is kept as a historical record.